Custom Claude artifacts, the interactive pages Claude builds from scratch for a request, can show teammates each other's changes as they happen, with no need to reload. You get this behavior in a shared artifact by asking Claude for it, in the same way that you ask Claude for other improvements and added features once the artifact has been built.